A Claude Code session gets more expensive the longer it runs, since Claude re-reads the earlier conversation on each turn and that old context counts toward usage. This holds even when the history is irrelevant, as when a finished bug fix is followed by an unrelated feature in one session. The history does eventually get summarized, by default on most current models when context approaches 400K tokens, but considerable usage can build up first. That automatic summarizing step is called auto-compaction.